Priyanka's front-end project has a `current` folder that is a symbolic link, which her file watcher repoints on every rebuild. Claude Code keeps failing on files beneath it, with two similar messages.

Claude Code confirms a path's resolution again after its permission check. `its symlink resolution changed after permission was checked` means a symlink along the path, or at the root of a Grep or Glob search, was replaced between that check and the operation; in a read refusal, the parenthesized phrase names the comparison that failed. `its parent-directory symlink resolution changed after permission was checked` means a directory on a write path no longer resolves to the approved location. Only the second appears before v2.1.251.

Since the refusal repeats on one path, she has two remedies: find what keeps rewriting the link, such as a build tool or watcher, or ask Claude to use the file's resolved path instead of the linked one.